When a Claude Enterprise member uses an MCP server inside the organization's network, tool arguments and results pass between the member's app and Anthropic over Anthropic's content delivery network (CDN), like other Claude traffic. From Anthropic, a request goes across that CDN and through the tunnel client's connection to the organization's proxy. On the third hop, the proxy sends the decrypted request along a route to the server. The feature that guards traffic between Anthropic and this in-network tunnel stack is the MCP tunnel.